# Code review: a Python cleanup function for Claude Enterprise plugins

The submitted function uses the Plugins API (Claude Enterprise only, not with HIPAA readiness enabled) to remove plugins that a release pipeline has retired:

```python
def cleanup(client, retired_ids):
    for plugin_id in retired_ids:
        client.organization.plugins.delete(plugin_id)
```

**Blocking: nothing verifies who made the plugin.** The organization's inventory also holds plugins that members and administrators add in claude.ai. `delete` calls `DELETE /v1/organizations/plugins/{plugin_id}` (scope `write:plugins`), which permanently destroys the plugin with all versions and files. Before treating a plugin as the pipeline's own, confirm that `created_by` is an `api_actor` whose `api_key_id` is one of the pipeline's keys.

**Blocking: versions need the same test.** Other people may have added versions, and since a single version cannot be deleted or spared, they go with the plugin. Read all pages of the version list, and skip the plugin if any `created_by` fails, `null` included.

```python
def ours(actor, key_ids):
    return (
        actor is not None
        and actor.type == "api_actor"
        and actor.api_key_id in key_ids
    )

def cleanup(client, retired_ids, key_ids):
    for plugin_id in retired_ids:
        plugin = client.organization.plugins.retrieve(plugin_id)
        if not ours(plugin.created_by, key_ids):
            continue
        versions = client.organization.plugins.versions.list(plugin_id, limit=50)
        if all(ours(v.created_by, key_ids) for v in versions):
            deleted = client.organization.plugins.delete(plugin_id)
            print(deleted.plugin_id)
```

`retrieve` maps to `GET /v1/organizations/plugins/{plugin_id}`, returns one plugin, and adds a need for `read:plugins`. Iterating `versions` fetches further pages automatically. The delete response has type `plugin_deleted`, with `plugin_id` and `id`.

**Note: plan for a `400`.** Deletion works on any plugin in a `manual` marketplace, even a departed member's, which is another reason for the checks. Plugins in a Git-synchronized marketplace are refused and must be removed from the repository, or the marketplace removed in claude.ai.